**The Cloud tab in Claude Code's VS Code extension (2.1.333)**

The Cloud tab in Claude Code's VS Code extension is a place from which sessions are opened, and version 2.1.333 improved that step in three ways. Remote Control sessions are labelled, a refused open says why it was refused, and a failed open links to claude.ai. The Cloud session list changed too: it keeps hiding a newly teleported session for as long as the local copy of that session exists.